Orders are stuck at an online photo-printing service, and a script is about to enlarge one engineer's Claude allowance. Until now, someone has copied the old figure onto a sticky note so that it can be put back later.

The script can fetch that figure itself. In the Spend Limits API for Claude Enterprise organizations, the effective cap is the limit that currently applies to a member. The Python SDK reads one member's monthly value like this:

```python
client = anthropic.Anthropic()

effective_limits = client.beta.organization.spend_limits.effective.list(
    user_ids=["user_01AbCdEfGh"], period=["monthly"]
)
```

Both `user_ids` and `period` are lists, even with a single entry each. During an incident this read comes first, before the raise, and the result is recorded for the rollback after the incident closes. The Enterprise Admin API key needs the `read:spend_limits` scope.